**Feedback submission and artifact publishing in HIPAA organizations**

Two things that developers may ask an administrator about after a Claude Enterprise organization applies the HIPAA configuration (unified or earlier) are sending feedback and publishing artifacts from Claude Code. The configuration disables both. A request to publish an artifact can't be carried out by Claude, and with feedback submission switched off, the commands that go missing in the terminal are `/bug` and `/feedback`.